An automated grader for a programming course has Claude compile student submissions. When a compile fails, Claude receives an empty result and has nothing to explain. The grader captures only standard output and discards the error stream where the failure messages went.

With the Claude API bash tool, each call is one round trip between Claude and the application. Claude sends a `tool_use` block holding the `command`, and the application runs it in its bash session. The application then returns the output, stdout and stderr together, in a `tool_result` block. The grader should therefore include both streams in that result. After receiving it, Claude does one of two things: it requests another command in the same session, or it responds with text. The grader's loop needs to handle both outcomes.